**Service account can browse memory stores but fails on archive**

*Our cleanup job on Claude Models on Google Cloud (Anthropic managed) lists memory stores fine, then gets a 403 archiving one. It holds `roles/claude.viewer`. What's missing?*

It lacks `memoryStores.archive`. Six IAM permissions govern memory stores, and Viewer carries just the two read-only ones, `memoryStores.get` and `memoryStores.list` (`GET /v1/memory_stores`). Admin and User have those as well. The other four belong to Admin and User alone:

- `memoryStores.create` for `POST /v1/memory_stores`
- `memoryStores.update`
- `memoryStores.archive` for `POST /v1/memory_stores/{memory_store_id}/archive`
- `memoryStores.delete` for `DELETE /v1/memory_stores/{memory_store_id}`

Grant the job `roles/claude.user` or `roles/claude.admin` on the Google Cloud project, and it will hold the archive permission.